The `action` field in a hookify rule's frontmatter takes one of two values. `warn` shows the rule's message but allows the operation, and it is the default. `block` prevents the operation or stops the session. In the rule template of the hookify plugin's `/hookify` command, the field is written as:

```
action: {warn|block}
```